A researcher's Windows tool joins Zoom meetings successfully, yet no video ever reaches it, and a teammate's build receives events late. The Zoom plugin's Windows message loop guide addresses both for apps on the Zoom Windows SDK. When no video frames arrive, it says to check the message loop in the main application loop. Callbacks such as `onRawDataFrameReceived()` are delivered through Windows messages, so pumping must continue after sign-in and joining. When callbacks are delayed, it says to make sure message processing is frequent enough.

The researcher confirms that her main loop keeps calling `PeekMessage` or `GetMessage`, followed by `TranslateMessage` and `DispatchMessage`. Her teammate looks at how often his loop gets back to the queue; the guide's example loops sleep 100 milliseconds per pass.